**Q: I'm new to OAuth. Our client secret got rotated, and the old one is in an MCP OAuth credential in a Claude API vault. Where does the new one go?**

Put it in `auth.refresh.token_endpoint_auth` on the beta Update a Credential endpoint (`POST /v1/vaults/{vault_id}/credentials/{credential_id}`). This object has a `type` of either `"client_secret_basic"`, meaning HTTP Basic authentication at the token endpoint, or `"client_secret_post"`, meaning POST body authentication. Both accept an optional `client_secret` to replace the stored one, with 1 to 512 characters allowed for `client_secret_basic`.

```json
{
  "auth": {
    "type": "mcp_oauth",
    "refresh": {
      "token_endpoint_auth": {
        "type": "client_secret_basic",
        "client_secret": "NEW_CLIENT_SECRET"
      }
    }
  }
}
```

The credential must already use one of the two methods, and it keeps its current method whichever `type` accompanies the secret.